`CLAUDE_CODE_PROCESS_WRAPPER` (Claude Code v2.1.208 or later) and the `processWrapper` setting (v2.1.210 or later) name a launcher script through which Claude Code starts its own processes. When that launcher can't run, Claude Code refuses to start the process instead of starting it unwrapped. A value that can't be used leads to the same refusal, and Claude Code reports the reason. Windows is the exception: the variable is ignored there, and processes start without the launcher.